Before Claude comments on a pull request, a review bot should fetch existing functions that do something similar. Text matching on function names misses most of them, since `load_user` and `fetch_account` share no words.

Embeddings, numerical vectors that let software compare meaning, suit this lookup. Anthropic has no embedding model, and Voyage AI is one third-party provider. Its recommended model for code retrieval and agentic coding is `voyage-code-4`. By default, each vector holds 1024 floating-point numbers. The model supports several output dimensions (256, 512, 1024 and 2048), so it generates Matryoshka embeddings: vectors with coarse-to-fine representations that can be shortened if the index grows too large.

Using the `voyageai` Python package:

```python
import voyageai

vo = voyageai.Client()
functions = ["def load_user(user_id): ..."]
code_embds = vo.embed(
    functions, model="voyage-code-4", input_type="document"
).embeddings  # 1024 dimensions each
```

Passing `output_dimension=256` returns shorter vectors. Stored vectors can be cut to their leading dimensions and normalized again.